**Does Claude Tag read-only mode freeze what's inside Bundles, like repos and credentials?**

No. Bundles give Claude access in channels, and read-only mode doesn't fully lock that access. In claude.ai, an organization owner or a Claude Tag admin can still create a Bundle or change what it holds, including its instructions, repositories, plugins, credentials, and domains. Some other people can make limited changes.

A channel's own Bundle is open to a further group: people who can edit the channel can also change what that Bundle holds. Each of these allowed changes can affect what Claude can use in a channel. Read-only mode is part of the Claude Tag API, a beta available only to Claude Enterprise organizations.